**Q: Looking at a Zoom scope string, how can I tell whether it's one of the old ones or the new ones?**

Check its format. The `zoom-oauth` skill in the partner-built Zoom plugin (Anthropic's knowledge-work-plugins repository) says Classic scopes, the legacy type for existing apps, use `resource:level`, where the levels are user, admin and master. Granular scopes, the fine-grained type for new apps, use `service:action:data_claim:access`. A granular example looks like this:

```
meeting:read:list_meetings:admin
```

Here the service is `meeting`, the action is `read`, the data claim is `list_meetings` and the access is `admin`; the access part is empty for user-level scopes. The skill's full comparison is in `concepts/scopes-architecture.md`, and each type has its own reference in `references/classic-scopes.md` and `references/granular-scopes.md`.